**Q: My team has both Ramp and Expensify connected. What does the report-builder skill use them for, and won't reimbursements show up twice?**

The report-builder skill in Anthropic's Small Business plugin draws card spend, expense categories, receipts and reimbursements from Ramp and Expensify. That data helps with expense-side reports and with catching spend that has not yet hit the books.

Reimbursements do appear in both systems. To handle the overlap, the skill tells Claude to pick one of them as the reimbursement source for each report, say which one it picked, and use the other only for detail that it uniquely holds. The skill applies the same rule to payment processors, where one system is chosen as the revenue source for a report.